`-p tests._alias_httpx` is the pytest flag that loads an early plugin calling `httpx2.alias_httpx()`, so that `httpx`-patching mocks see requests from `anthropic` Python SDK 1.x. If the project already defines `addopts`, add the flag to that value and keep the options that were there. Projects that configure pytest in `pytest.ini`, `setup.cfg` or `tox.ini` handle it the same way as `pyproject.toml`.

```toml
[tool.pytest.ini_options]
addopts = "<existing options> -p tests._alias_httpx"
```